A spreadsheet-cleanup agent on the Claude API has file access to the whole project folder, including the directory where its eval results are written. Its developer wants the correct cleaned-up answer printed next to each grade so reviewers can judge failures quickly.

Normally that matches Claude Platform's hillclimb workflow (rounds of changes scored on an eval). Where an extra results page, a static HTML file beyond `report.html`, shows a grade, it puts what the case expects beside it. The exception fits this agent: if the app under test can read the flow directory, where the page is stored, expected answers are left off the page entirely. When the app has no such access, expected answers appear beside the grades, within the held-out rule that limits what the page may show about test-split cases and keeps them from feeding the next change.